**Q: Writing error handling for Update Plugin. Which codes should I branch on, and where are they in the response?**

Read `error.details.error_code` in the response body. For `POST /v1/organizations/plugins/{plugin_id}` in the Claude Enterprise Plugins API, the endpoint-specific values are:

| `error_code` | HTTP status |
|---|---|
| `cmek_key_disabled` | 400 |
| `cmek_key_network_blocked` | 400 |
| `scan_failed` | 400 |
| `sandbox_egress_restricted` | 403 |
| `scan_pending` | 409 |
| `skill_name_taken` | 409 |

Several codes share a status, so the status alone won't identify the cause. `scan_failed` means the version did not pass its content scan and cannot be served, while `scan_pending` means the scan is still running and you should retry after it finishes. General HTTP errors can also be returned, so keep a fallback branch.